**Can a workspace I moved to Legacy ZDR get Frontier Safeguards back?**

*Last month I switched a workspace to the Legacy ZDR card while we reorganized buckets. We run Claude Models on Google Cloud (Anthropic managed). How do I resume?*

Create a new workspace, and put it on the **Enterprise Frontier Safeguards** card. That is the route back on Claude Models on Google Cloud (Anthropic managed).

Selecting the **Legacy ZDR** (Legacy Zero Data Retention) card did more than release your customer-owned bucket. It took that workspace off Enterprise Frontier Safeguards (EFS, in beta) altogether. If another workspace needs to change buckets later, the **Data retention** page also lets you select a different bucket under **Sealed Safety Data storage**, after you talk to your Anthropic account team.